Mei, a bioinformatics researcher, reaches her project folder through a short link as well as by its full path. She wonders whether both routes count as the same place when Claude Code looks for folder instructions.

For `AGENTS.md`, the spelling matters. Claude Code's agents-md mod compares paths by spelling. The engine, when handling `CLAUDE.md`, resolves a symlinked alias of the working directory before deciding whether a file is inside it.

The mod attaches a subdirectory's `AGENTS.md` only for a file read under the session's project root, and a file elsewhere gets nothing. A path written through Mei's alias is compared as written, so it may not match that root. The mod's README lists this among the loader facts a plugin cannot reach through today's events, in `claude-md-or-agents-md` (the default) and `claude-md-and-agents-md`.